Arjun maintains an MCP (Model Context Protocol) server and wants to check how it connects under older and newer protocol negotiation. He has been editing the `protocolEra` value in his server file back and forth between runs.

The MCP Inspector's `--protocol-era <era>` flag sets the protocol era to negotiate from the command line. It takes `legacy`, `auto`, or `modern`. In the CLI and TUI clients it can override a file's `protocolEra`, so the file stays as it is:

```bash
mcp-inspector --tui --config ./servers.json --protocol-era legacy
```

The web client has a tighter rule. There the flag requires an ad-hoc target, one server named directly as a command or URL, and it is rejected alongside a file:

```bash
mcp-inspector --server-url https://api.example.com/mcp --transport http --protocol-era modern
```